`ZoomAPIClient` is an example class in the Zoom plugin's Marketplace Publishing & ISV Guide for making Zoom API calls on behalf of a specific customer. It is constructed with an account ID. Each request first obtains a valid token for that account through `getValidToken`, then calls the endpoint under `https://api.zoom.us/v2` with a Bearer authorization header and a JSON content type.

```javascript
async request(method, endpoint, data = null) {
  const token = await getValidToken(this.accountId);
  
  const response = await axios({
    method,
    url: `https://api.zoom.us/v2${endpoint}`,
    headers: {
      'Authorization': `Bearer ${token}`,
      'Content-Type': 'application/json'
    },
    data
  });
  
  return response.data;
}
```